**Q: I run Claude Code inside a sandbox, and it asks me to paste a sign-in code instead of finishing the login automatically. How do I get the automatic handoff back?**

The automatic browser return works only when Claude Code can listen on `127.0.0.1`, because the browser sends the sign-in result to a local port there. When that port can't be opened, you see `The browser can't return the sign-in to Claude Code automatically` and paste a code instead.

Check that your sandbox's policy allows listening on local ports, then sign in again. If listening should already work in your environment and the notice still appears, run `/feedback` so that the report includes your environment details.